Feedback in roughly 30–60 seconds, free of the luck of hitting a good vein, comes from testing an agent configuration on single-turn decision probes instead of playing Minecraft. The result is a score plus the probes that the configuration failed. It supports the main loop, which is to edit `system` inside the `AGENT = dict(...)` block of `my_agent.py` and re-run. In Anthropic's Agent Battle workshop, this fast check is the command `python3 my_agent.py --eval`.